**What Claude does when a `401` omits the metadata pointer**

A remote MCP server's `401` normally tells Claude where the protected resource metadata is through `resource_metadata` in its `WWW-Authenticate` header. With that pointer missing, Claude can still infer the location by making requests to the MCP server's own origin. On a platform that doesn't serve `/.well-known/*` paths this inference cannot succeed, which is why it counts as a fallback and not as the main route. The first address tried is `/.well-known/oauth-protected-resource/<your-mcp-path>`, and the second is `/.well-known/oauth-protected-resource`.